Devon is reviewing a teammate's pull request at a game studio. The change sets up automatic renewal of an OAuth token for an MCP server, and Devon wants a checklist of what has to be present and what may be left out.

For the `anthropic_beta_vault_credential` resource in the Anthropic Terraform provider, the `auth.mcp_oauth.refresh` block has four required arguments: `client_id`, `refresh_token_wo`, `token_endpoint` and `token_endpoint_auth`. Three more are optional: `refresh_token_wo_version`, `resource` and `scope`. Devon confirms that the four required ones appear in the pull request. The teammate also included `refresh_token_wo_version`, the number to change whenever the write-only refresh token changes, and omitted `resource` and `scope`, which is allowed.

```terraform
refresh = {
  client_id                = "example_client_id"
  refresh_token_wo         = "example_refresh_token"
  refresh_token_wo_version = 1
  token_endpoint           = "https://auth.example.com/token"
  token_endpoint_auth = {
    client_secret_basic = {
      client_secret_wo         = "example_client_secret"
      client_secret_wo_version = 1
    }
  }
}
```